A streaming response in the Model Context Protocol (MCP) Streamable HTTP transport, revision 2026-07-28, begins when the server opens a Server-Sent Events (SSE) stream scoped to one request, for example a `tools/call`. The server may emit notifications related to that request, such as `notifications/progress`, and then sends the JSON-RPC response, after which the stream closes. A JSON-RPC notification that the client POSTs gets no stream. When the server accepts it, the reply is `202 Accepted` with no body, and otherwise the reply is an HTTP error status.